# Configuration of background sessions in Claude Code 2.1.143

A background session in Claude Code can be dispatched from the `claude agents` dashboard, or an existing session can be sent to the background with `/bg` or by detaching with `←`. Version 2.1.143 addressed which settings such a session starts with and which it retains.

**At dispatch.** The 2.1.143 changelog states that `claude agents` accepts `--add-dir`, `--settings`, `--mcp-config` and `--plugin-dir`, and applies them both to the dashboard and to the background sessions dispatched from it. A second group, `--permission-mode`, `--model`, `--effort` and `--dangerously-skip-permissions`, sets defaults for dispatched sessions. Sessions launched from `claude agents` also began to honor `permissions.defaultMode` from settings.json, a value that had previously been overridden to auto mode.

**When backgrounding.** The `/bg` command now preserves `--mcp-config`, `--settings`, `--add-dir`, `--plugin-dir` and `--strict-mcp-config`, so a session keeps its MCP servers and settings across respawn. Both `/bg` and `←`-detach preserve two further flags. With `--fallback-model` kept, a backgrounded worker degrades to the fallback model on overload instead of hard-failing. With `--allow-dangerously-skip-permissions` kept, the forked worker still has bypass-permissions available in its Shift+Tab cycle.

**After idling.** A background session that wakes from idle retains the model and effort level that were set for it.

**In the file system.** For repos where worktrees are impractical, the release added the setting `worktree.bgIsolation: "none"`, under which background sessions edit the working copy directly without `EnterWorktree`. Worktree cleanup also changed: a failed `git worktree remove` no longer triggers a fallback to `rm -rf`, which prevents the loss of gitignored or in-progress files.